The final `DELETE /v1/user_profiles/{id}` request, sent after you archive the Claude Platform workspaces that had an end customer's user profile attached, must go through a workspace that isn't archived. Should the Claude API respond with a `400`, follow the error message, which can include a time to wait before you retry. When the delete succeeds, every archived workspace keeps the deleted ID in its `user_profile_id` field, and you have no way to clear it.